Keeping a Slack channel clean is the reason to answer a particular message inside its thread. Channel-level posts are the right place for starting a new topic, announcing something or putting a question to the entire group. A conversation already under way shouldn't get a fresh thread; the reply belongs on the original message, once it has been located. This etiquette is part of `slack-messaging`, a skill in the partner-built Slack plugin at anthropics/knowledge-work-plugins.